**How to call the Claude API from Python with an Okta identity**

This procedure uses Workload Identity Federation (WIF), in which a JWT issued by an Okta custom authorization server is exchanged for a short-lived Anthropic access token.

1. Write a function that POSTs a `client_credentials` request to Okta's `/v1/token` endpoint and returns the `access_token` string.
2. Pass that function, uncalled, as `identity_token_provider` to `WorkloadIdentityCredentials`.
3. Give the credentials to `anthropic.Anthropic` and send messages normally.

```python
import os
import httpx2
import anthropic
from anthropic import WorkloadIdentityCredentials


def fetch_okta_token() -> str:
    response = httpx2.post(
        f"{os.environ['OKTA_ISSUER']}/v1/token",
        data={
            "grant_type": "client_credentials",
            "scope": "anthropic.access",
            "client_assertion_type": "urn:ietf:params:oauth:client-assertion-type:jwt-bearer",
            "client_assertion": build_signed_client_assertion(),
        },
    )
    response.raise_for_status()
    return response.json()["access_token"]


client = anthropic.Anthropic(
    credentials=WorkloadIdentityCredentials(
        identity_token_provider=fetch_okta_token,
        federation_rule_id=os.environ["ANTHROPIC_FEDERATION_RULE_ID"],
        organization_id=os.environ["ANTHROPIC_ORGANIZATION_ID"],
        service_account_id=os.environ["ANTHROPIC_SERVICE_ACCOUNT_ID"],
        workspace_id=os.environ.get("ANTHROPIC_WORKSPACE_ID"),
    ),
)

message = client.messages.create(
    model="claude-opus-5-6",
    max_tokens=1024,
    messages=[{"role": "user", "content": "Hello, Claude"}],
)
print(next(block.text for block in message.content if block.type == "text"))
```

`build_signed_client_assertion()` is a helper that you write. It builds the RFC 7523 client assertion, a JWT signed with the private key of your Okta app, which is how `private_key_jwt` authentication works. The `scope` must be one that the app has been granted; `anthropic.access` is an example name.

`fetch_okta_token` contacts Okta on every call and stores nothing. That is the intended design, since the Python SDK calls the provider again each time the Anthropic access token approaches expiry and should receive a fresh Okta token.

Teams porting this client to another language need the matching option name. TypeScript uses `identityTokenProvider`, PHP uses `identityProvider`, and C# uses `IdentityTokenProvider`. Go takes `option.WithFederationTokenProvider()`, Java takes `IdentityTokenConfig`, and Rust takes `.identity_token()`.